`ANTHROPIC_WEBHOOK_SIGNING_KEY` is the environment variable that holds the signing secret for Claude Managed Agents webhooks, the value prefixed with `whsec_`. The beta SDK method `client.beta.webhooks.unwrap()` takes the secret from this variable when it verifies a delivery. In the Python SDK, constructing the client with no arguments picks it up from the environment:

```python
import anthropic

client = anthropic.Anthropic()  # reads ANTHROPIC_WEBHOOK_SIGNING_KEY from env
```